One morning a logistics coordinator opens Claude to check a skill he relies on, and the sidebar entry he used to click, Customize, is gone. He wonders where his skills and connectors are kept now.

His employer has a Claude Enterprise plan, and on Enterprise plans the Plugins page takes the place of Customize in the sidebar. Anthropic described the change in the Claude changelog on December 7, 2026. Enterprise members now find both skills and connectors as plugins, gathered on that one page. The coordinator should look in the sidebar for the Plugins page and open it, and there he will find the skill presented as a plugin, on the same page as connectors.